**`passthrough` user profiles on Amazon Bedrock and Google-managed Google Cloud**

`passthrough` is an access type for a user profile, the record that attributes Claude requests to an end customer. It works on Amazon Bedrock and on Claude Models on Google Cloud (Google managed). So does `application`, the other type: on these two cloud platforms, a profile may be created with either value.